**`BetaComplianceReviewEnforcementAction`**

`BetaComplianceReviewEnforcementAction` is a type in the Claude platform's beta Compliance API for an action that Anthropic took on flagged traffic. Its listed type is `BetaComplianceReviewRefusalAction`, an object meaning that at least one listed message ended in a refusal. New types can appear, so a client should accept a type that it doesn't know. The refusal object carries this field:

```json
{"type": "refusal"}
```